**Resumable Messages replace the usual pause continuation**

Resumable Messages, in beta on the Claude Messages API, let one turn span several requests. They also change the handling of `pause_turn`, the stop reason for a server-tool loop that reached its iteration limit. For a request that enables them, the paused response is continued with its resumption token. Leaving the token out is risky: a continuation request with Resumable Messages enabled and no token can return a 400 error.